# Pre-release checklist: leftover overrides in Anthropic TypeScript SDK code

Settings added during development can change how the Anthropic TypeScript SDK behaves after release. Search the codebase and the deployment environment for each item.

- [ ] **`timeout`, on the client or on a request.** Any value, large or small, switches off the long-request check, which otherwise refuses a non-streaming Messages request whose `max_tokens` exceeds 21,333. Rely on a `timeout` to bypass the check only where the call can neither stream nor drop to 21,333 or less.

- [ ] **A custom `anthropic-version` header.** Left alone, the SDK sends the API version that belongs to its own major version. A second argument such as `{ headers: { "anthropic-version": "My-Custom-Value" } }` on `client.messages.create()` replaces it for that request, and might bring incorrect types and other unexpected or undefined SDK behavior.

- [ ] **`logLevel` and `ANTHROPIC_LOG`.** When both are present, the client option wins over the environment variable. From most verbose to least, the choices are `'debug'`, `'info'`, `'warn'`, `'error'` and `'off'`. With neither set, the level is `'warn'`, which shows warnings and errors.

- [ ] **`new Anthropic({ logLevel: "debug" })`.** This level writes out HTTP requests and responses, headers and most bodies included. Some authentication-related headers, `authorization` and `x-api-key` for example, are redacted, yet sensitive data inside bodies might remain visible.

- [ ] **Anything that parses SDK log lines.** The messages are meant for debugging only, and a later release may alter their format or content.

- [ ] **Deprecation warnings in the console.** Lowering the level won't hide them, because they can show at any level, `'off'` included. Warnings about a deprecated model or `thinking` setting go through `console.warn` even when a custom logger is configured.